# Comparison: three removals and the traces they leave in the Compliance API

Content created in claude.ai can vanish in different ways, and Anthropic's Compliance API shows each differently. The table concerns a chat, along with its attached files, tool-generated files and artifacts.

| | User deletes the chat in claude.ai | Retention policy deletes the chat | One generated file is deleted |
| --- | --- | --- | --- |
| Reading the chat | Succeeds; `deleted_at` is populated | 404 `Chat conversation not found` | Succeeds; the chat is not deleted |
| Main clue | `claude_chat_deleted` activity | No `claude_chat_deleted` activity is recorded | File missing from `generated_files` |

**User deletion.** The chat stays listed, stripped of its message content. Attached files are usually deleted along with it, subject to exceptions, and no `claude_file_deleted` activity is written for them, which is why reconciliation turns to the chat's own delete activity. Artifacts usually share the fate of the chat they were created in. Both artifact endpoints then report 404 `not_found_error`, the answer for any ID that matches no readable artifact version:

```text
Artifact version not found: 'claude_artifact_version_01KmNpQrSt3UvWxYz5AbCdEfG'
```

**Retention removal.** The chat itself becomes unreadable, and the Activity Feed says nothing about the deletion. A job that learns of removals only from delete activities will never notice these chats are gone.

**Single-file removal.** The chat is alive, a tool-generated file returns 404, and the `generated_files` array on the chat's messages no longer lists it. The file might have been deleted on its own; that is a possible explanation rather than a certain one.